**Short chats succeed, all-day sessions break**

A genealogy service's agent answers quick questions without trouble, but research sessions that trace a family for hours fail after an upgrade from 0.17.0. The company's model calls pass through an inference provider that refuses compaction requests.

Self-hosted Claude Managed Agents has a setting for this case: `compaction.summary_triggers`. It applies when a model gateway, proxy, or inference provider refuses compaction requests and the deployment is upgrading from 0.17.0 or earlier. Without it, long sessions fail.

Under `compaction.summary_triggers`, list every model ID that the agents use, each with a token count equal to 60% of that model's context window. If a model's window were 200,000 tokens, for example, the count would be 120,000. Work out the figure separately for each model ID.